Which IAM permission lets a caller on Claude Platform on AWS see what work is waiting for a self-hosted sandbox? The answer is `GetEnvironment`. That action authorizes the work-listing endpoint, which takes the environment's ID in its path and was made available on Claude Platform on AWS on June 10, 2026. Its full form is `GET /v1/environments/{id}/work`.